# Troubleshooting: a Claude Code theme makes no sound in the Desktop app

Start by looking at the title bar of the session in the Claude Desktop app's Code tab. Whether it shows a speaker button tells you which list to follow.

## No speaker button

1. **The version is too old.** Run `/status` in the Code tab. Before v2.1.329, the mod's `$.theme.set` call fails with an error such as `theme.set does not know the attribute "sound"`. Update the Desktop app and start a new local session.
2. **The mod didn't load.** Confirm that it loaded before you examine its sound.
3. **A value is out of range.** The call fails, and the error names the field, as in `sound.cues.done.layers[0].gain is a number, 0 to 1`. A mod whose `catch` block logs the error and sets the theme again without `sound` still shows its look, but no button. Find the logged error in the transcript and correct that field.
4. **Another call replaced the theme.** A later `$.theme.set` without `sound`, or a `$.theme.clear()`, from any mod removes the sound. The button goes too, unless the app is showing it for a `$.audio.play` clip. Send `sound` in the same call as the rest of your theme, and turn off any other mod that sets a theme.

## The button is on, but sounds are missing

The app holds sounds back in three situations:

| Situation | What can still play | Fix |
| :- | :- | :- |
| A permission prompt or question is waiting | Only `cues.ask` | Answer it |
| Dictation, a voice call, or a reply read aloud is in progress | Neither the ambience nor any cue | End it |
| The window lacks focus | Only `cues.done` | Click in the window |